**A consultant's approval hit a connection we can't find**

*A contractor who works with several of our customers approved for one of them. Linked billing said `This organization already has an active connection`, yet every profile for that customer is unlinked. Stale data on Anthropic's side?*

Consider a simpler explanation first. In Claude Platform OAuth linked billing (beta), this `user_profile_already_linked` description means that the selected Claude organization is already connected through another of your user profiles. When none of this customer's profiles shows as **Linked** on the User profiles page, the person might have selected an organization that belongs to a different customer of yours. Someone with access to several organizations could do exactly that. Send the contractor to approve again, and ask them to check which organization they select.